# Before and After: Splitting One Broad AWS Federation Rule

A team runs production, staging and development workloads in AWS account `123456789012`, each under its own IAM role. All of them call the Claude API through Workload Identity Federation (WIF), in which a federation rule maps an AWS-signed identity token to an Anthropic service account.

## Before

To get all three environments working at once, the team wrote a single rule whose `subject_prefix` was `arn:aws:iam::123456789012:role/*`. It covered the three roles, and it also covered every other IAM role in the account. Any principal able to assume one of those roles could obtain a federated Anthropic token.

## After

- **Three rules replace one.** Production, staging and development each have a distinct rule instead of sharing a widened prefix.
- **Each `match` block is as narrow as its workload allows.** It names one full role ARN with no trailing `*`.
- **The account is checked a second time.** A CEL `condition` matches the `aws_account` field in the token's `https://sts.amazonaws.com/` claim, guarding against a misconfigured prefix.

## When an EKS workload joins

A later service runs in an EKS pod and presents a Kubernetes-projected token. Its Anthropic-side setup has three parts: a federation issuer, a service account and a federation rule. The Claude Console wizard creates them from the Workload identity page (`platform.claude.com/keys/workload-identity`): click **Connect workload**, then select the **AWS** tile. The same values can go to the Admin API instead. The team applies its per-environment layout there too, starting with a rule for the production pod alone.